**Our DBA created a locked-down role for the Claude apps gateway, and now boot fails on a Postgres permission error. What do I ask her to grant?**

Ask for `CREATE` on the gateway's schema. A Postgres permission error when the Claude apps gateway boots means its database role lacks DDL rights (the rights to define objects such as tables) on that schema.

Read the exact error text before sending the request. If it says `must be owner of table`, the `CREATE` grant is only part of the fix, and she also needs to make the role the owner of the gateway's tables.